Two workspaces in one Google Cloud project, say one for development and one for production, hold separate resources on Claude Models on Google Cloud (Anthropic managed). They don't restrict who reads, uses, or manages those resources, however. A person's IAM (identity and access management) role is granted on the project and therefore covers both workspaces. Which of the two a request goes to is named in the request's base URL.